**Checking the sign-in before a live demo**

Before each workshop, a coding instructor sends Claude Code a throwaway message such as "say hi" to prove that he is still signed in. He would rather not discover a dead login in front of thirty students.

Claude Code has a direct check that needs no test message. At the prompt, he types:

```text
/status
```

If his stored claude.ai login has expired, the output includes a `Login` row reading `Expired — log in again`. That tells him about the problem before any model request fails with `Login reached its time limit` or `Login expired`. When he sees that row, he runs `/login` to sign in again and then starts the class. The same `/status` command also confirms which authentication method is active, which helps on a laptop that holds more than one credential.